An owner on a Claude Team or Enterprise plan controls which models are available to the organization. This applies to Claude Fable 5.2, Fable 5.1, and Fable 5. All three are offered on paid plans, Team and Enterprise included, yet a member may still not see a given Fable model if the organization has not enabled it.